**I noticed `create-sequence` is written with a hyphen in the monday.com connector's tool list. I take it a few of the tool names use hyphens instead of underscores?**

That's right. The monday.com connector's listing in the Claude marketplace shows three tools with hyphenated names: `create-sequence`, `get-timeline-items` and `create-timeline-item`. The connector's other multi-word tool names use underscores. Examples include `create_workspace` and `list_workspaces` for workspaces, `create_folder` for folders, `move_object`, and `manage_agent`. So the timeline tools are listed as `get-timeline-items` and `create-timeline-item`, with hyphens, even though similar names such as `create_folder` use an underscore.